**Searching meetings and creating Zoom Docs over MCP**

Searching meetings semantically, retrieving meeting assets, retrieving recording resources, and creating Zoom Docs from Markdown are the four jobs around which one hosted Zoom service is currently built. That service is the Zoom MCP surface, which clients call over the Model Context Protocol (MCP). The description comes from the Zoom plugin for Claude, a partner-built plugin in the anthropics/knowledge-work-plugins GitHub repository, in its zoom-mcp skill.